**I want to join Claude Code's OpenTelemetry events to session transcripts in our warehouse. What keys line up, and can I treat them as stable?**

Three keys match fields in the transcript:

* `message.uuid` on `user_prompt`, `assistant_response` and `api_response_body`
* `request_id` on the API events, persisted as `requestId` on the transcript's assistant entries
* `tool_use_id` on `tool_result` and `tool_decision`, on `assistant_response` events for messages sent with a tool, and on `safety_event` events except those for the end of a turn

Don't treat them as a stable contract. The transcript entry format is internal to Claude Code and changes between versions, so these joins are version-specific, and a pipeline built on them can break on any release.